# Prompt review: a customer one-pager request for Claude

A seller drafted this message in a Claude sales project. The company is fictional.

```
Make a one-pager for Northfell from my territory review deck.
```

**Comment 1: the reader is missing.** Say who will read it, for example a CFO who has not been in the meetings.

**Comment 2: the content is undefined.** Ask for the outcome in the headline, three results with numbers, the plan with dates and owners, the next step, and your contact details.

**Comment 3: the sources are unnamed.** Point Claude to the pilot report in the project for results and the latest email thread for dates, and have it credit both at the foot of the page.

**Comment 4: nothing is excluded.** Tell Claude to leave out pipeline coverage, deal size, forecast category, discount limits, price and other customers' names. End by asking what you should confirm before sending.

**Comment 5: the deck itself needs checking.** Begin with the pull date in each footer, since pipeline numbers change daily, and ask Claude to pull the report again if deals have changed since then. Next, compare totals, stages and risk flags with your CRM and your own view of each deal. Finally, read anything bound for a customer and remove internal numbers such as deal size or pipeline coverage.

**Comment 6: the deck is for your team.** In Claude Slides, a team can share and edit a deck directly in Claude, but others can't open a new deck until it is shared. Click Share, add your manager and sales engineer, and grant edit access.